**`effort` and `permissionMode` in a Claude Agent SDK `AgentDefinition`**

Both fields are optional settings on a subagent definition. `effort` is the agent's reasoning effort level and accepts `'low'`, `'medium'`, `'high'`, `'xhigh'`, `'max'` or a number. `permissionMode`, of type `PermissionMode`, is the permission mode for tool execution inside the agent. Setting it does not mean it always takes effect, because the subagent inheritance rules decide when it applies.

```typescript
"code-reviewer": {
  description: "Expert code review specialist.",
  prompt: "You review code for security and performance.",
  effort: "high"
}
```